**Does Anthropic ever keep our Claude API content past the retention window, and would we find out?**

Yes, rarely, and Access Transparency makes it visible. Access Transparency is the feature that gives your organization an audit record of Anthropic personnel's access to your data, delivered through the Compliance API. Anthropic sometimes holds specific content longer than the standard retention window. One example is severely harmful content, confirmed by a safety review, that an ongoing investigation still needs. With Access Transparency enabled, that preservation is logged: an event whose type is `cmek_preserve` appears in your organization's Compliance API Activity Feed, where you can read it alongside your other activities.